**Query clinic: five requests to the Compliance API local session list**

Every request below varies this call, which lists metadata for sessions run on users' machines in Claude Enterprise organizations:

```bash
curl --fail-with-body -sS -G \
  "https://api.anthropic.com/v1/compliance/apps/sessions/local" \
  -H "x-api-key: $ANTHROPIC_COMPLIANCE_ACCESS_KEY" \
  -H "anthropic-version: 2026-10-21" \
  --data-urlencode "created_at.gte=2026-07-01T00:00:00Z" \
  --data-urlencode "limit=100"
```

The reply has the shape `{"data": [...], "next_page": ...}`. Each entry is a `compliance_local_session` with a `clls_` `id`, `organization_uuid`, nullable `workspace_id`, `user` (`id` and nullable `email_address`), `product_surface`, `created_at`, `updated_at`, and `tags`.

**1. A July window.** Adding `created_at.lt=2026-08-01T00:00:00Z` is valid because the upper bound is later than the lower one. Bounds must be RFC 3339 timestamps with a UTC offset, and the trailing `Z` supplies it.

**2. Identical bounds.** The same timestamp on `created_at.gte` and `created_at.lte` is accepted. If either side uses `created_at.gt` or `created_at.lt` instead, equal bounds produce 400 Bad Request. Reversed bounds produce the same error.

**3. One person's sessions.** This cannot be expressed in the query. The local list, unlike the remote session list, has no user or organization filter. It covers every linked organization the key can read, and time is the only way to narrow it.

**4. July sessions that are still in use.** Keep the July window and add `updated_at.gte=2026-08-10T00:00:00Z`. The `created_at` filters bound first activity, while this one keeps sessions whose last inference call is at or after the given time. It is intended for polling since a previous pass, and it leaves ordering and pagination as they were.

**5. Everything in one response.** `limit` tops out at 500, and omitting it yields 100. Results run from newest to oldest by `created_at`, with ties settled in a fixed server-side order. None of them include transcript content.